Resumable Messages, a beta feature of the Claude API, changes how the web search tool's `max_uses` search cap is counted. When a turn is resumed with a resumption token, the cap covers each request separately and no longer covers the turn as a whole. A turn that spans several such requests can therefore make more web search calls in total than the `max_uses` number.